No stored activity and a `null` `attestation` might seem ready for a decision-table lookup, but the set-aside rules of the Compliance API's daily Security posture check run before any comparison. When the response also shows `status` `descriptive`, rule S4 removes the entry, and it gets no Match, Expected, or Look into verdict. The control `allowed_invite_domains` has exactly this combination in a sample first run and is set aside under S4.